# Design note: why Agent Skill evaluation does not rest on assertions alone

Assertions, the verifiable statements graded PASS or FAIL against an output, are the most measurable part of evaluating an Agent Skill. They have two limits, and the other evaluation signals make up for them.

**Assertions can be wrong.** A check that always fails both with the skill and without it may not be about the skill at all. The assertion may be broken, demanding something the model cannot do. The test case may be too hard, or the assertion may be looking at the wrong property. Such checks need repair before the next iteration.

**Assertions are incomplete.** Grading and pattern analysis examine only what the author thought to check. A human who reads each test case's real output beside its grades brings a fresh perspective, and can catch unanticipated issues, answers that are technically right but off the point, and faults that resist pass/fail wording.

Iteration therefore uses three signals, each answering a different question:

- *What specifically is missing?* Failed assertions point to a skipped step, an unclear instruction or an unhandled case.
- *Is the result actually good?* Human feedback points to a mistaken approach, weak structure or an unhelpful outcome.
- *Why did it happen?* Execution transcripts, the full logs of the model's actions in each run, reveal the cause.

Transcripts translate directly into edits. When the agent disregarded an instruction, that instruction may be ambiguous. When the agent spent time on steps that produced nothing useful, the related instructions may need to be simplified or dropped.